**I keep seeing the name Mythos. Am I right that it sits at the top of Anthropic's range?**

Yes. Mythos is Anthropic's most capable model class, with frontier capabilities across domains, according to the company's July 24, 2026 article on choosing a Claude model. Anthropic describes the class as especially capable in three areas: coding, long-running agent tasks, and solving problems that AI has not reliably handled before.

You may meet it under two names, because the Mythos class ships as both Claude Mythos and Claude Fable. They are two packages of the same underlying model.